**Doesn't `x-should-retry: true` always trigger a retry?**

*I understood that the Anthropic Go SDK obeys that response header everywhere. My `client.Beta.Agents.New()` call still returned a server error straight away. Can I just call it again?*

Check first. The header governs retries for most methods, such as `client.Messages.New()`, but some create methods, including the beta `client.Beta.Agents.New()`, follow a stricter rule. They retry only on a 429 response or a failure to connect. Every other error comes back to your code unretried, even when the response carries `x-should-retry: true`.

After a server error, the Claude API might already have created the resource. The same is true when the connection dropped or timed out after the request went out. Look for the resource before you repeat the call, or you could end up with two.